**An error report should not itself be malformed**

Gluing a broken argument string between quote marks by hand can produce a second piece of broken JSON, since that string may contain quotes and other special characters. When an application tells Claude that fine-grained streamed tool input failed to parse, a JSON library does the escaping correctly:

```python
wrapper = {"INVALID_JSON": raw_input}
content = json.dumps(wrapper)
```

In this Python code, `raw_input` is the unparseable text, and `content` is the string placed in the error `tool_result`. Strict tool calls with a block still open are omitted from the next request instead. The wrapper's only key is `INVALID_JSON`.